**What a personal Microsoft account can do through Claude's Microsoft 365 connector**

The Microsoft 365 connector is an Anthropic-hosted integration that lets Claude work with Microsoft services through a set of named tools. On Free, Pro, Max, and Ultra plans, a person can connect a personal Microsoft account, such as an Outlook.com, Hotmail, Live, or MSN address. Team and Enterprise plans don't show this option.

A personal account receives the connector's tool set with some tools removed. The Teams tools are absent, and so are these six:

- `chat_message_search`
- `find_meeting_availability`
- `outlook_find_available_time`
- `outlook_create_filter`
- `outlook_delete_filter`
- `outlook_set_vacation`

Two of the remaining capabilities behave differently for a personal account. The `read_resource` tool is present but narrower: Teams content, SharePoint sites or pages, and meeting transcripts are all out of its reach. The tools whose names match `sharepoint_*` are also present, but despite the name they operate on the person's own OneDrive. That scope covers shared items the person has added to their OneDrive, and these tools don't use the `Sites.Read.All` permission.

Write tools, the tools that change or send something rather than only reading it, need no administrator approval for a personal account. No admin setting exists for them, so they are usable from the moment the account is connected. Three safeguards on write tools remain in force for personal accounts: attribution, rate limits, and the attachment restriction.